# Questions and answers: how AirOps chases friction

**Where does the phrase "chases friction" come from?**
It is part of a session title from Code w/ Claude 2026: "How AirOps chases friction to build AI products with Claude." The session can be watched as a recording.

**What does the talk offer?**
AirOps shares opinionated lessons that it drew from building AirOps Next on Claude Managed Agents and the Claude Agent SDK.

**Which names fall under AirOps Next?**
There are three: Quill, Playbooks and Inbox.

**Does AirOps treat execution as the hard part?**
No. The session description opens with the claim that Claude solved execution, and it does not specify a model version for that claim. It places the greater difficulty in what appears next, when agents are shipped into a specialized professional workflow such as content marketing.

**What appears at that point?**
According to the description, two harder problems surface. One is getting agents to fit the workflow that marketers are already running. The other is engineering a harness, the system built around the model, that clears the enterprise quality bar.

**Whose assessment is this?**
It belongs to AirOps. The description speaks for the company and labels the lessons from AirOps Next as opinionated.